# Handoff memo: taking over the Claude Tag API automation

You're inheriting our scripts that call the Claude Tag API, which is in beta and open only to Claude Enterprise organizations. Every request carries `anthropic-beta: experimental-claude-tag-2026-10-21`. These notes cover four `403` responses, each identified by the value in `error.details.error_code`.

**The kind of key.** The API accepts an Enterprise Admin API key that belongs to the organization as a whole. Anything else gets `organization_level_scoped_api_key_required`, with the message "this API takes a scoped API key that is bound at the organization level". Our primary owner is the person to ask for the right key.

**The key's scopes.** The reporting script only reads, so its key needs `read:claude_tag`. The provisioning script makes changes, so its key needs `write:claude_tag`. When a key lacks the scope that an endpoint requires, the code is `api_key_scope_missing`, and the fix is a key with that scope.

**A refusal that looks like a scope problem.** The message "changes through the Claude Tag API are not enabled for this organization" comes with `claude_tag_writes_not_enabled`. It describes the organization and not the key: the organization can only read through this API. Ask the Anthropic account team what we can change.

**Deleting a credential.** A Claude Tag Bundle holds repositories, plugins, credentials and domain entries. If deleting one of its credentials returns `claude_tag_credentials_not_enabled`, the message begins "Bundle Credentials are not enabled for this organization". The credential endpoints are unavailable to the organization in that case, so ask an organization owner to delete the credential in claude.ai.